`logFormAssistance(leadId, sessionData)` is the Salesforce example in the Form Completion Assistant use case, a guide in the partner-built Zoom plugin (GitHub repository anthropics/knowledge-work-plugins). The async function logs a co-browsing assistance session, in which a support agent views a customer's form and guides them through it, onto a Salesforce lead. It calls `salesforce.leads.update` and fills four custom fields: the date, the duration, whether the form was completed, and the agent's ID.

```javascript
async function logFormAssistance(leadId, sessionData) {
  await salesforce.leads.update(leadId, {
    Form_Assistance_Date__c: new Date(),
    Assistance_Duration__c: sessionData.duration,
    Form_Completed__c: sessionData.completed,
    Agent_Id__c: sessionData.agentId
  });
}
```